An accounts payable agent for a restaurant group reads invoices and pays vendors through the Claude API. Its payment tool accepts a payee as free text, copied by Claude from whatever the invoice email says. One email announced new payment details, and the developer noticed that nothing would question them.

Tool output can carry text that an attacker has influenced, so a risky tool should take its values from the application's own records. A payee, address, or URL should not be used straight from Claude's call.

Two approaches fit. The tool can take an ID and look up the payee, address, or URL itself, or it can check the value against a list that the application keeps. For the restaurant group, the payment tool could accept an invoice ID and fetch the vendor's payee from the group's records.